**The `result` field returned by a `tool.call` hook**

`result` is the field a Claude Code mod's `tool.call` hook sets to answer a tool call on its own. The hook returns an object containing `result` and never calls `next`, so the tool doesn't run and no permission prompt appears. For a built-in tool, the value should follow the shape of that tool's own result, as given in the types for your Claude Code build. Whatever the hook returns is everything Claude learns about the call.